`result.error` describes the failure of a dynamic workflow run in Claude Managed Agents (beta). It appears inside the `result` of a `workflow_run.status_ended` event, and only when `result.type` is `"error"`. It holds a `type` and a `message`. The `message` is a short sentence written by the server that contains no content from the run, so it is safe to log. `workflow_run.status_ended` has no top-level `error` field. The `result` has this shape:

```
{"type": "error", "error": {"type": ..., "message": ...}}
```